A new policy on an AI security server may deny requests it shouldn't, and real traffic shows where. Claude Enterprise Inference hooks offer a way to watch those verdicts first. The server gets live checks and returns the same allow or deny answers it would give when enforcing, yet a denied request still reaches the model, as does a request made while the server is unreachable. Once the verdicts look right, the organization can start enforcing. This trial state is called shadow mode.